**Can I override rate limits for a single workspace, and undo that later?**

Yes to both. In the Claude API's beta Organization endpoints, Set Workspace Rate Limits either sets or clears rate-limit overrides. Each call applies to one rate-limit group in one workspace:

```
POST /v1/organizations/workspaces/{workspace_id}/rate_limits/{rate_limit_id}
```

Because the same endpoint handles setting and clearing, you return to it when you want an override gone. To see a workspace's rate limits, call List Workspace Rate Limits:

```
GET /v1/organizations/workspaces/{workspace_id}/rate_limits
```

The listing path needs only the workspace ID, while the setting path also takes a `{rate_limit_id}`.